`ticket-analyzer` is the example agent in the `engineering-workflow` template of the create-cowork-plugin skill, part of Anthropic's knowledge-work-plugins repository. Its description reads: "Use this agent when the user needs to analyze tickets, triage incoming issues, or prioritize a backlog." The last three fields of its frontmatter are set as follows:

```markdown
model: inherit
color: cyan
tools: ["Read", "Grep"]
```

The tool list therefore has two entries, `Read` and `Grep`, the color is cyan, and the `model` value is `inherit`.